On his first day maintaining admin tooling at a Claude Enterprise company, a junior engineer wants a quick terminal check of who a coworker's Plugin has been given to, before he writes any real code.

One curl call to List Plugin Shares in the Plugins API does it:

```bash
curl https://api.anthropic.com/v1/organizations/plugins/$PLUGIN_ID/shares \
    -H 'anthropic-version: 2026-10-21' \
    -H "Authorization: Bearer $ANTHROPIC_API_KEY"
```

He sets `PLUGIN_ID` to the ID of a member-owned Plugin, prefixed `plugin_`. `ANTHROPIC_API_KEY` must hold an Admin API key with the `read:plugins` or `read:org_audit` scope, or a Compliance Access Key with `read:compliance_org_data`, which is accepted only while the Compliance API is enabled. The `anthropic-version` header is needed because the call omits the optional `anthropic-beta: ce-plugins-2026-09-01` header. A 200 response holds a `data` array of shares, newest grants first, and a `next_page` token or null.